`inferenceFoundryApiKey` is the key in the managed configuration of Claude Desktop on 3P (third-party) that holds the API key for Azure AI Foundry inference. The app names it "Azure AI Foundry API key". Its type is string, and it is available since version 1.2581.0. One limit applies to where it can be set: the key is not available in the Admin Console.